**The peek panel in agent view**

The peek panel is a quick look at one session inside agent view, the Claude Code screen opened with `claude agents`. Select a row with the arrow keys and press `Space` to open it. It shows the session's most recent output, or the question the session is waiting on, rather than the full transcript. Type a reply and press `Enter` to send it without leaving agent view. These shortcuts may change, since agent view is in research preview.